**Briefing: connector coverage in the Legal Productivity Plugin**

**Subject.** The Legal Productivity Plugin is an AI-powered plugin for in-house legal teams in Anthropic's knowledge-work-plugins GitHub repository. Its CONNECTORS.md file groups the tools it can work with into categories, gives each a placeholder starting with `~~`, and shows which MCP servers are included.

**Scope.** There are nine categories. Calendar is written `~~calendar`, chat `~~chat`, and email `~~email`. Cloud storage is `~~cloud storage`, and the office suite is `~~office suite`. E-signature appears as `~~e-signature` and the project tracker as `~~project tracker`. The remaining two are CLM, written `~~CLM`, and CRM, written `~~CRM`.

**Gaps.** Seven of the nine categories have at least one included server. CLM and CRM are the exceptions, with no MCP server included for either. For CLM the file suggests Ironclad and Agiloft as options, and for CRM it suggests Salesforce and HubSpot.

**Office suite.** Microsoft 365 is the MCP server included under `~~office suite`. The alternative named for this category is Google Workspace.

**Project tracking.** Under `~~project tracker`, the plugin includes an Atlassian server, listed as "Atlassian (Jira/Confluence)". Two alternatives are given: Linear and Asana.

**Practical reading.** A team on Microsoft 365 and Atlassian finds included servers for its office suite and project tracker. If that team also uses Ironclad or Salesforce, those products are listed only as options and come with no included server.